**A settings file for a Claude Platform OAuth app, line by line**

The variable names below are our own. The URLs come from Claude Platform OAuth.

```ini
APPROVAL_PAGE=https://auth.claude.com/oauth/authorize
PAR_URL=https://auth.claude.com/v1/oauth/par
TOKEN_URL=https://auth.claude.com/v1/oauth/token
REVOKE_URL=https://auth.claude.com/v1/oauth/revoke
CLAUDE_API=https://api.anthropic.com
ASSERTION_AUDIENCE=https://auth.claude.com
```

`APPROVAL_PAGE` is the authorization endpoint, which a person's browser opens. Its path has no `/v1`, so it can't be derived from the prefix of the next three lines.

`PAR_URL`, `TOKEN_URL` and `REVOKE_URL` are the pushed authorization request, token and revocation endpoints. All three live under `/v1/oauth/`, and each `POST` to them includes client authentication parameters in its body.

`CLAUDE_API` names a different host. Calls for user profiles go there, and so do requests that bill a customer.

`ASSERTION_AUDIENCE` is the one line to copy from the app itself. It fills the `aud` claim of the client assertion, the JWT that authenticates the app. The right value is the **Expected audience** on the app's **Client authentication** tab, and the URL shown here is only an example. The claim holds exactly one audience. Neither the client ID nor a full endpoint URL such as `TOKEN_URL` belongs in it.

Two caveats apply to the whole file. Claude Platform OAuth is a Beta Service, meaning prerelease software: endpoints, parameters and behavior can change during the beta, and it might not be suitable for production use. It is provided under the developer's agreement with Anthropic, such as the Commercial Terms of Service, and the Service Specific Terms. Also, an app that makes sign-in requests consults the "Sign-in scopes, tokens, and claims" reference alongside the general endpoint and parameter values, and follows it wherever the two disagree.